Streaming refusals, in which a safety classifier stops a Claude response while it streams, have a different status per API on the Claude API and Claude Platform on AWS. For the Messages API they are available. For Managed Agents they are in beta. Both statuses cover all models, and in both APIs streaming refusals are always on. The two platforms have the same support.